**My Claude Code agent team keeps reporting failed writes to a teammate's inbox. What should I try, and is anything permanently broken?**

Start by asking the sending agent to resend the message. One cause is another agent holding the inbox lock for too long, and that contention is transient and clears on retry. The recipient got nothing from the failed attempt, so the resend is what delivers the message. Then check two things on your machine: whether the disk has free space, and whether your user can write to `~/.claude/teams` and the files under it. Claude Code stores teammates' mailbox files in `~/.claude/teams/{team-name}/inboxes/`, and the write fails whenever it can't create or update the file there.